**Q: I'm a first-year analyst and not sure how projected costs get filled in. How does the 3-statement-model skill in anthropics/financial-services project expenses?**

It uses the percent-of-Net-Revenue method. In the skill's formula reference, part of Anthropic's model-builder agent plugin, each forecast line equals Net Revenue multiplied by that line's own percentage assumption. Five lines are forecast this way: Cost of Revenue, S&M (sales and marketing), G&A (general and administrative), R&D (research and development) and SBC (stock-based compensation).

```
Cost of Revenue (Forecast) = Net Revenue × Cost of Revenue % Assumption
S&M (Forecast)             = Net Revenue × S&M % Assumption
G&A (Forecast)             = Net Revenue × G&A % Assumption
R&D (Forecast)             = Net Revenue × R&D % Assumption
SBC (Forecast)             = Net Revenue × SBC % Assumption
```

The base is Net Revenue, meaning Gross Revenue less returns, allowances and discounts.